Print statements with timestamps surround each Claude call in a crossword-clue generator, and its author reads them by scrolling through a terminal. He would rather have proper traces come out of the application code he already runs.

OpenTelemetry SDK tracing on Claude Platform fits this goal. OpenTelemetry is an open standard for traces, and SDK tracing is the form that is set up in the application's own language. Setup has two parts: running the install command for that language, and setting up a tracer provider, the OpenTelemetry object that creates traces. Configuration then happens through SDK options and through environment variables.

Because the install command depends on the language, he should take it from the SDK tracing page, whose URL returns Markdown:

```bash
curl https://platform.claude.com/docs/en/manage-claude/opentelemetry/sdk.md
```

The same page covers tracer provider setup, the SDK options and the environment variables.